**Q: What's the "Fix with Claude Code" option I see on red squiggles in VS Code, and what happens if I click it?**

It's an action that the Claude Code VS Code extension shows on editor errors, warnings, and failed tests. Selecting **Fix with Claude Code** puts a fix request into the prompt box of the chat panel.

The action is controlled by `claudeCode.showFixActions`, which defaults to `true` and requires extension v2.1.331 or later. If you find it distracting, search VS Code's settings for that name and uncheck it. If you expected the option and don't see it, check that your extension is at least v2.1.331 and that the setting is on.